**`ccr.environment.id`, `ccr.runner.id` and `client.platform`**

These three OpenTelemetry attributes describe Claude Code sessions that run in a self-hosted environment. `ccr.environment.id` is the environment's ID, such as `ccpool_...`, and is included when available. `ccr.runner.id` is the ID of the self-hosted runner that runs the session, and `OTEL_METRICS_INCLUDE_SESSION_ID` (default true) controls it. Both require Claude Code v2.1.341 or later. `client.platform` records where the session was started from, with values such as `web_claude_ai`, `scheduled_trigger` or `unknown`, and requires v2.1.345 or later.